# Claude Code's two prompt cache buckets: "main conversation" and "everything else"

Claude Code sorts every API request into one of two fixed buckets and picks a prompt cache time to live (TTL) per request. The TTL is how long a cached prefix survives without use. The **main conversation** bucket holds interactive turns, non-interactive `-p` runs, Agent SDK turns, and the helpers that Claude Code runs inline with those. The **everything else** bucket holds requests made outside that conversation, including subagents, workflows, in-process teammates, forks, compaction, and session titles.